An astronomy education site wants its lead agent to stay on two observatory websites while a helper searches more broadly. The developer gives the helper an allow-list with those two sites plus a forum, hoping the helper's longer list opens the forum up.

It does not. In Claude Managed Agents multiagent sessions (beta), web tool domain lists layer and never widen. A roster agent, meaning one the coordinator can delegate to, has its `web_search` and `web_fetch` calls bound by three sets of `allowed_domains` / `blocked_domains`: its own, those of every agent that called it, and the coordinator's current lists.

Allow-lists intersect, so the helper reaches only the two observatory sites. Block-lists combine as a union, so a domain blocked at any layer is blocked for the helper. To let the helper use the forum, the coordinator's allow-list must include it and no layer may block it.